**Q: Totally new to this. Does EFS come with a separate contract, and is being a console admin all I need to set it up?**

Enterprise Frontier Safeguards (EFS) is in beta and is available under your agreement with Anthropic, such as the Internal use only terms, the Commercial Terms of Service, and the Service Specific Terms. On Claude Platform on AWS, the Claude Console Admin role is one of three prerequisites. Your organization also needs access to EFS, and your IAM principal needs IAM permissions. The work happens in the Claude Console, opened from the AWS Console, in three parts: add your storage buckets and encryption keys, turn on EFS for a workspace, and check your setup. Plan first, since some choices can't be undone.